Govern is the policy feature of the MuleSoft MCP server, as described in the MuleSoft plugin listing in the Claude marketplace. According to that listing, Govern applies and enforces policies across an organization's full landscape. The examples it names are PII detection (PII is personally identifiable information), semantic routing and token controls. The listing adds that this applies to the infrastructure the organization already runs.